**My Claude agent fires off the next tool call the moment a result comes back. How do I get it to stop and think?**

The behavior you want more of is interleaved thinking: reasoning that Claude does between tool calls, after a result returns and before the next call or the answer. It is part of adaptive thinking, where Claude itself determines whether a result deserves more thought. On the models that interleave this way, such as Claude Opus 5.6, Claude often skips thinking when the next call is obvious.

Two levers help when it moves on too fast. You can raise the effort setting, or you can add a line to the system prompt that asks Claude to reflect on each tool result before it acts.